**I copied `agent-identity` to the new Compose directory. Am I done?**

*Self-hosted Claude Managed Agents on Docker Compose, agent identity turned on. I dragged the folder across and moved on.*

Two things remain to check. First, the copy should be made with `cp -a`, adding `sudo` if root owns the directory, so redo it that way:

```bash
cp -a <old-compose-directory>/agent-identity <new-compose-directory>/
```

That directory holds the key that signs agent tokens. Second, open the new release's `docker-compose.yml` and repeat the `volumes:` edit you made in the old one. Both the copy and the edit are part of every upgrade for a Compose deployment with agent identity, and both are done while the old release is still running.